The Slack plugin's `draft-announcement` command includes three practices on how a Slack announcement should be ordered. Its instruction on priority reads "Lead with the most important information — don't bury the point." The opening line should be clear and descriptive enough to work as a headline. For the close, the command asks for a clear call to action or next step, with the condition that one is applicable to the announcement.